After a trade show, a marketing coordinator at a solar equipment distributor has a stack of new contacts. He wants to add entries, look up ones that already exist, and remove a few added by mistake, and he wonders whether a chat-based prospecting tool handles individual entries.

Unify, a plugin in the Claude marketplace for finding, enriching, and sequencing prospects, includes four tools for object records, the individual entries that belong to an object. They are `create_object_record`, `get_object_record`, `find_unique_object_record`, and `delete_object_record`.

Going by the names, `create_object_record` fits his new contacts and `delete_object_record` fits the mistakes. Two tools concern retrieval: `get_object_record` gets a record, and `find_unique_object_record` finds a unique one. Unify's marketplace listing shows the names of these tools and does not spell out the inputs that each one takes.